# Timeline: an app integration from creation to retirement

An app integration is the Claude Console record that registers an app for App Attest, Apple's proof that an installation is genuine. Swift apps use it with Claude for Foundation Models (beta, OS 27 betas) to call Claude without an embedded key.

**Before day one.** Someone with the admin role in the Claude Console organization collects the Apple Developer Team ID and selects the workspace to bill. A workspace where Anthropic Human Review is turned off won't work with App Attest. The selection is fixed for good: an integration has one workspace and can't switch.

**Creation day.** In Xcode, the app target gains the **App Attest** capability under **Signing & Capabilities**. The admin opens `platform.claude.com/keys/app-integrations`, clicks **Create app integration**, and supplies a name, the workspace, the Team ID and between one and 32 bundle IDs. The **Overview** tab then shows a client ID starting with `clid_`, which goes into the app:

```swift
ClaudeLanguageModel(name: .sonnet5, auth: .appAttest(clientID: "clid_..."))
```

**Retirement or compromise.** The App integrations page lists integrations from every workspace in the organization, with a **Workspace** column and a **Workspace** filter to narrow it. At the end of the row, the admin opens **More actions** (three dots), picks **Revoke** and confirms. Tokens already issued are revoked, and devices can't obtain more. All bundle IDs in the integration lose access together.

**Afterward.** Revocation has no undo. Bringing an app back takes a new integration and an app update that carries the new client ID.